**`tool_name` in a `connector_tool` resource**

`tool_name` holds the published name of the connector tool that an RBAC (role-based access control) role permission applies to. It appears on `connector_tool` resources returned by the Claude API's List RBAC Role Permissions endpoint, available to Claude Enterprise organizations only. There is one exception to the plain name. If the published name contains characters outside `[a-zA-Z0-9_-]`, or collides with a reserved form, the server encodes it into a stable `{prefix}_{32-hex}` form: a shortened readable prefix of the name plus a hash. The published name cannot be recovered from the encoded value.